**Default sort order for Claude's Usage and Cost Analytics API? I need the smallest consumers at the top.**

Add `order=asc`. The beta Usage and Cost Analytics API ranks rows by the metric named in `order_by`, puts the largest first by default, and reverses that when you send `order=asc`. The ranking spans the entire date range you requested.

If you omit `order_by`, the usage endpoint ranks by `total_tokens` and the cost endpoint ranks by `amount`. To list API keys in a Claude Console organization starting with the fewest requests, include these parameters in a request to `GET /v1/organizations/analytics/usage`:

```text
group_by[]=api_key_id&order_by=requests&order=asc
```